Access that an operator had removed can reappear during a rollback of self-hosted Claude Managed Agents, and so can a previous signing key, the key that the server uses to sign workload authorization grants (beta) for agents. To prevent it, make the same removals and key change again ahead of startup. The place to make them is where the earlier state comes from: the files of the release being rolled back to.